**Q: I'd love to show Claude a couple of sample calls for my tool so it gets the ID format right. Is there a place for that, and can the samples be rough sketches?**

There is a place, but the samples must be exact. A tool definition in the Claude Messages API has an optional `input_examples` part that shows Claude what a good input looks like, such as a full job number:

```json
"input_examples": [
  {"project_id": "MEG-2026-0142", "fields": ["phase", "status"]},
  {"project_id": "MEG-2025-0417", "fields": ["lead", "hours"]},
  {"project_id": "MEG-2024-0233"}
]
```

Each example must be valid against the tool's `input_schema`, the JSON Schema that lists its parameters. If one isn't, the API returns a 400 error. When `project_id` is listed as required, for instance, every example has to include it.